**Q: My existing code turns on extended thinking with `{"type": "enabled", "budget_tokens": N}`. I can just swap the model name to Claude Sonnet 5.5 and keep that, can't I?**

No. Claude Sonnet 5.5 (`claude-sonnet-5-5`) does not accept the older `{"type": "enabled", "budget_tokens": N}` form of the `thinking` parameter. It uses adaptive thinking, in which the model decides how much to reason for each request, and an effort level takes the place of the token budget as your control.

In the Anthropic Python SDK, replace the old `thinking` argument with these two arguments:

```python
thinking={"type": "adaptive"},
output_config={"effort": "high"},
```

Effort can be `"low"`, `"medium"`, `"high"`, `"xhigh"` or `"max"`, with `"high"` as the default. Thinking tokens count toward `max_tokens`, so leave headroom there.